**The 2,000-scope nesting limit for Claude Code mods**

Each file in a Claude Code mod's hooks module may nest scopes, such as loops, blocks and functions, at most 2,000 levels deep. Going beyond that keeps the module from loading until the code is restructured with shallower nesting. You can catch the problem from your shell with `claude plugin validate`, or see it in a session's `hooks module did not load:` line, which names the file. Both give the reason `code nested too deep to scan: more than 2000 scopes`.